A platform engineer is asked to move a locally running research chat onto her company's hosting provider. She needs to find the server code that does not depend on the laptop setup, and to know which endpoints to route.

In the Chat SDK × Claude Managed Agents quickstart (`managed-agents/chat-sdk` in anthropics/claude-quickstarts), that code is `src/app.ts`, the platform-neutral API core. It exposes four routes: `/api/chat`, `/api/sessions`, `/api/history` and `/api/activity`.

These routes form one Hono app, so the project runs anywhere that can host Hono: she mounts `deployedApi()` and serves the page statically. The binding constraint is duration rather than runtime, since `/api/chat` stays open for the whole turn and serverless caps are often seconds. The demo `getUser` in `src/bot.ts` trusts every caller, so she should keep platform-level access protection on any deploy that ships before it is replaced.